The maintainer of a data-cleanup agent wants to inspect every shell command and file operation before it happens. With the Claude Agent SDK, hooks on tool use gave that checkpoint. In Claude Managed Agents (beta), built-in tools run automatically inside the session sandbox, so the maintainer needs a different way to see them.

The setting that fits is `permission_policy`, which is configured per tool and accepts `always_allow`, `always_ask` or `auto`. Using `permission_policy: always_ask` lets the client review every call to a built-in tool. When a call pauses for approval, the client answers with a `user.tool_confirmation` event.

The `auto` policy works differently: the server evaluates each call, and any call it evaluates as safe runs without reaching the client. Because this maintainer wants to see all of the calls, `always_ask` is the policy that replaces the old hooks.